**Q: Why would an element chart matter to whoever is drafting our brief?**

Because the fact section of an MSJ brief is often built directly off the chart's supported rows. That is the reason the `/claim-chart` skill in Anthropic's claude-for-legal `litigation-legal` plugin lists `litigation-legal:brief-section-drafter` as a related skill. A civil element chart lays out the elements of a cause of action or defense and gives each one a state such as `supported`, `partial`, `disputed`, `needs-discovery` or `gap`. The `supported` rows are the ones the drafter can work from, and every cell is pin-cited to its source. The chart itself is not a brief or a filing. It is a draft, and the attorney verifies the cites.